**Does the preserved-thinking replay probe need my auth headers in the capture so it can resend the requests?**

No, and they should never be there. A capture holds two things only: the request body and the `anthropic-beta` header. Leave out `x-api-key` and `Authorization`. The probe, `drop_block_probe.py`, replays captured conversations to see which `thinking` blocks the Claude API drops on models with preserved thinking, such as Claude Sonnet 5.5. It reads nothing from a capture beyond the body and that beta header, and it warns you if a capture carries a credential. For authentication against `/v1/messages` it uses `ANTHROPIC_API_KEY` or `ANTHROPIC_AUTH_TOKEN`. The probe is first-party only and cannot replay captures taken on Amazon Bedrock or Google Cloud Vertex AI.